**Keep PHI out of these Claude Desktop sessions**

Protected health information (PHI) doesn't belong in Claude Desktop sessions that run on either of two providers: Claude Models on Google Cloud (Anthropic managed) and Claude Platform on AWS. The rule applies even where HIPAA readiness has been turned on. It follows from the scope of Anthropic's Business Associate Agreement (BAA), which does not extend to Claude Desktop on those providers.